**Q: Any way to know beforehand, without removing anything, whether Claude Tag will let me pick my authorization server's bundle again on reconnect?**

Yes, by borrowing another dialog. On the **Federated agent access** page, go to **Cloud roles** and click **Connect an AWS role**. That dialog offers the same bundles you'd see when connecting an authorization server. Look through its **Access bundle** list for your server's bundle, then click **Cancel**; you don't need to connect a role. If the bundle appears, you can choose it again. If it's missing, or the dialog shows no list at all, the server will have to go into another bundle, which changes the `profile_id` in its tokens.